Hassan, a QA tester on a Mac with macOS 15, notices that Claude operates his apps in windows behind whatever he has open. He isn't using the machine during those runs and would prefer that Claude simply take over the screen.

One setting for computer use controls this. Computer use is the beta feature, on Pro, Max, and Ultra plans, that lets Claude click, type, and navigate apps from Claude Cowork and Claude Code in Claude Desktop. On macOS 15 or later it works in the background by default. To change that, Hassan opens Settings > Capabilities and finds the Computer use section. If the section isn't there, he goes to Settings > System and looks under This computer. He then sets How Claude uses the apps you allow to "Full control," and Claude takes over the screen while it works.